**I assume the Beautiful.ai connector can search for more than just my presentations, like templates or images. Is that so?**

Yes. Beautiful.ai MCP, the Beautiful.ai connector in the Claude marketplace, lists six search tools, each starting with `find_`. Only one of them, `find_presentations`, is named for presentations themselves. Two are named for templates: `find_presentation_templates` and `find_team_slide_templates`. The remaining three are `find_image_asset`, `find_shared_slides` and `find_workspace_users`. Going by those names, the connector's searches reach image assets, presentation templates, presentations, shared slides, team slide templates and the users in a workspace.